After a long contract-drafting session, the developer of a legal writing assistant looks at a transcript with two authors. The app requested Claude Opus 5.6, one turn was declined, and Claude Opus 5.5 took over as the fallback model. She now wants to send the thread back to Claude Opus 5.6 and wonders whether the reasoning from either stretch is lost.

The standing advice on Claude Platform is to leave the conversation on the model that answered. If it does return to the model first requested, Claude reads the thinking of both models, its own and the fallback model's. One exception applies: some model pairs work only on certain cloud platforms, which the Preserved thinking guide lists, so she should check her pair and platform there.

The opposite direction differs. No permitted fallback model can read the thinking of the model that declined, so it answers without that reasoning.